**Review checklist for a Salesforce SOQL request**

Each check reflects the Salesforce REST API reference at `salesforce/skills/salesforce-api/references/api.md` in Anthropic's claude-tag-plugins repository, part of its salesforce plugin. SOQL is the query language sent to `GET /query`.

**Address and headers**
- The URL begins with `${SALESFORCE_INSTANCE_URL}/services/data/vXX.0/`, with a real version filled in. The version used throughout the reference is `v66.0`, from the Spring '26 release.
- `Authorization: Bearer ${SALESFORCE_ACCESS_TOKEN}` is present.
- A request that carries a body also sends `Content-Type: application/json`.

**Paths to parent records**
- Fields on a parent are reached by dot paths, and no path runs deeper than 5 levels.
- A standard lookup loses its `Id` suffix, so the parent behind `AccountId` is read as `Account.Name`.
- A custom lookup changes `__c` to `__r`, so the parent behind `Parent__c` is read as `Parent__r.Name`.

**Dates**
- Literal dates have no quotation marks.
- A date follows `YYYY-MM-DD`, and a datetime follows `YYYY-MM-DDThh:mm:ssZ`.
- Relative periods use the built-in literals, for instance `YESTERDAY`, `TODAY`, `THIS_MONTH`, `LAST_QUARTER` or `THIS_FISCAL_YEAR`.
- Literals that need a count put it after a colon, as in `LAST_N_DAYS:n`, `NEXT_N_DAYS:n`, `N_DAYS_AGO:n` and `LAST_N_FISCAL_QUARTERS:n`.

**String literals**

Four characters are escaped with a backslash inside a string literal:

| Character | Written as |
|---|---|
| `'` | `\'` |
| `\` | `\\` |
| `%` | `\%` |
| `_` | `\_` |

The following query passes both the parent-path check and the escaping check:

```
SELECT Id, Account.Name FROM Opportunity WHERE Account.Name = 'O\'Neil'
```